**Snowflake connector for Claude Tag: what it does**

The Snowflake connector for Claude Tag gives Claude the ability to run read-only queries against an organization's Snowflake warehouse. It works in any channel where the connector is on. Once it is connected, Claude can answer questions about warehouse data and include charts in the thread. The queries run under Claude's own Snowflake credential, which an admin creates and adds in Organization settings.